**Security guidance for MCP tunnels on Claude Platform**

The MCP tunnels Security guide from Anthropic covers three subjects: hardening guidance, credential rotation, and breach response. MCP tunnels let a Managed Agent or a Messages API request use an upstream MCP (Model Context Protocol) server, and on Claude Platform they are in research preview. The guide is a recommended next step after installing the tunnel stack on a Kubernetes cluster with the Anthropic Helm chart. It is published at `https://platform.claude.com/docs/en/agents-and-tools/mcp-tunnels/security`.